Running your own egress proxy, which swaps placeholder values for real secrets as requests leave, is how secret substitution can be achieved on a self-hosted sandbox in Claude Managed Agents (beta). The workaround is needed because the built-in mechanism for this behavior, the `environment_variable` credential stored in a vault, is not yet supported when the sandbox is self-hosted.